**Q: We use message threads together with Resumable Messages. A turn is unfinished and there's no usable token. Can I stay on the thread, or do I resend everything?**

That depends on what you change. With Resumable Messages (beta, Claude Platform) on a message thread, the rule is to send the full conversation in a new create request. The one exception is when all you do is add a `user` message, for example to ask Claude to continue, in which case a new create request isn't needed.

That exception has a fallback of its own. If the request that adds the `user` message returns `thread_not_found`, send the full conversation in a new create request after all.